`prefix_mismatch_behavior` is a field inside `thinking.block_binding` in a Messages API request. It controls how Claude Sonnet 5.6 treats a failed prefix check, the test that nothing before a returned thinking block (system prompt, tools, earlier messages) has changed. A failure produces a 400 error by default. If an edit is unavoidable, set the field to `"drop_block"`, send the `thinking-binding-controls-2026-08-01` beta header, and keep doing so until the conversation ends:

```json
{
  "model": "claude-sonnet-5-6",
  "max_tokens": 16000,
  "thinking": {
    "type": "adaptive",
    "block_binding": { "prefix_mismatch_behavior": "drop_block" }
  },
  "messages": [{ "role": "user", "content": "..." }]
}
```